**Q: I'm new to Claude Code and keep seeing "mods" mentioned. Are they isolated from my machine the way browser extensions are supposed to be?**

No, Claude Code mods aren't sandboxed. A mod is a plugin that runs code inside Claude Code, and that code has the permissions of the user who installed it. If you install one, it runs with your permissions, not a reduced set. You also don't have to opt in to the feature: mods are on by default in Claude Code v2.1.286 and later. On a machine that an organization manages, an administrator can use managed settings to decide whether mods run there and which ones do.